**No SDK here, only shell scripts. Which URLs stop and restart a scheduled Claude agent?**

Claude Managed Agents scheduled deployments have three lifecycle endpoints, all `POST`:

- `POST /v1/deployments/{deployment_id}/pause`
- `POST /v1/deployments/{deployment_id}/unpause`
- `POST /v1/deployments/{deployment_id}/archive`

The feature is in beta, and over raw HTTP you send the `managed-agents-2026-04-01` header yourself:

```bash
curl -fsSL -X POST https://api.anthropic.com/v1/deployments/$DEPLOYMENT_ID/pause \
  -H "x-api-key: $ANTHROPIC_API_KEY" \
  -H "anthropic-version: 2026-10-21" \
  -H "anthropic-beta: managed-agents-2026-04-01"
```

Pause suppresses future scheduled triggers while running sessions continue. Unpause resumes at the next occurrence without backfilling missed ones. Be careful with archive in a script, since it is terminal: the schedule stops and the deployment can't be modified afterward.